**Q: Our dev boxes sit behind a bastion. I thought Claude Desktop's host allowlist only cared about the final machine, so I listed just the dev boxes. Is that enough?**

Not with Claude Desktop v3.1623.0 or later. On those versions, an SSH session's jump hosts, such as the bastion you pass through, also have to match a pattern in `sshHostAllowlist`, the managed setting that limits where Desktop SSH sessions can connect.

List the bastion next to the destinations:

```json
{
  "sshHostAllowlist": ["*.devboxes.example.com", "bastion.example.com"]
}
```

Here the first pattern covers `devboxes.example.com` and its subdomains, and the second is an exact, case-insensitive match for the host `bastion.example.com`.